Which tools fire again when saved traffic is resent? An IT help-desk agent on Claude Sonnet 5.5 has its own password-reset tool and also reaches a ticketing system through an MCP connector. Its developer wants to replay captured Messages API requests to test preserved thinking, the check that replayed thinking blocks match an unedited history.

The two kinds of tool differ. The application's own tools do not execute in a replay, because the capture already holds their results. Server-side tools (web search, code execution, MCP connectors) run on the API side, so they run again if the model calls them.

`drop_block_probe.py` closes that gap by setting `tool_choice` to `none` on every request that declares tools, so neither kind can be called. Leave the tool definitions in the capture: the check compares the tool set, while `tool_choice` lies outside it.